For a Claude API agent that was created from a file, the `agent_...` ID you need to start a session is already in your repository. Look up the file's path in the `resources` map and read `id` from the entry:

```json
"./agents/summarizer.md": {
  "kind": "agent",
  "id": "agent_011CYm1BLqPXpQRk5khsSXrs",
  "version": "1",
  "hash": "d23251c8d99b3613a64f3f8d87f5fad4",
  "stamp": "1"
}
```

Beside that map are a top-level `version` and an `origin` object giving `base_url`, `organization_id`, and `workspace_id`. The file with this layout is `claude-lock.json`, which `ant apply` writes in `ant` CLI 1.30.0 or later.